**Q: Surely Anthropic doesn't charge for a reply that fails my JSON schema? I assumed those come back as errors.**

They are charged. On Claude Opus 5.6 and Claude Sonnet 5.6, when a structured-output request never produces output matching the schema, the Claude API returns a billed HTTP 200 with `stop_reason: "schema_enforcement_failed"`. In the Batches API the same request is marked `succeeded`.

The SDKs raise no API error for this response and do not retry it, so monitoring that watches HTTP status or API errors will miss it. Your application has to compare `stop_reason` with `"schema_enforcement_failed"` itself. Amazon Bedrock is the exception: it reports the failure as a 400, or as an `error` event on a stream.